Customers' data-residency and governance requirements are easier for Zendesk to meet when model processing stays in the hosting regions the company already uses. By Zendesk's account, staying there spares customers from approving or managing one more cloud subprocessor. Since its infrastructure already sits on Amazon Web Services (AWS), Zendesk serves Claude, the model behind its custom agents, through Amazon Bedrock.